**Q: My project doesn't start with a standard dev command. Do I have to write the whole preview setup from scratch before Claude can run it in Claude Desktop's Code tab?**

You don't have to begin from an empty file. Claude creates the initial preview server configuration based on your project. A preview server is the dev server that Claude starts and opens in the Browser pane to verify its changes.

Because your app uses a custom dev command, edit `.claude/launch.json` so that it matches your setup. Keep in mind that configured preview servers aren't available in an SSH session, where you start the server on the remote machine and forward its port to your computer.